While editing a dashboard, a data engineer named Tomás had Claude Code send a helper off to review his ETL scripts. His account reached its usage limit during the review, and he assumed everything the helper had found was gone.

That helper was a background subagent, which runs concurrently in its own context while the user keeps working. When a background subagent's run ends on an API error, such as a usage limit or a repeated server error, Claude Code marks the subagent as failed. Claude then receives a message that names the API error and includes the subagent's last output.

Tomás can therefore ask Claude which error stopped the review and what the subagent last reported. Once the limit clears, he can ask Claude to retry the review or resume the subagent.